Resumable Messages, in beta on the Claude Messages API with the header `resumption-2026-10-08`, comes with request rules and limits. They address which fields can change between the requests of a turn, the lifetime and size of the resumption token, and stops that return no token. The resumption token is the value in `stop_details.resumption.token` that a paused response provides when its resumption type is `available`. Anthropic's reference on Resumable Messages requests and limits holds these rules.